**How often does Claude Code send spans? Can I change it?**

Claude Code exports trace spans in batches, and `OTEL_TRACES_EXPORT_INTERVAL` controls the interval between those batches. The value is in milliseconds, and the default is 5000, or five seconds. Setting `1000` exports every second, while `10000` stretches the interval to ten seconds:

```bash
export OTEL_TRACES_EXPORT_INTERVAL=1000
```

The variable only matters once tracing is on. Distributed tracing in Claude Code is in beta and off by default; it needs `CLAUDE_CODE_ENABLE_TELEMETRY=1`, `CLAUDE_CODE_ENHANCED_TELEMETRY_BETA=1`, and an exporter chosen with `OTEL_TRACES_EXPORTER`. Metrics and logs have their own interval variables, `OTEL_METRIC_EXPORT_INTERVAL` and `OTEL_LOGS_EXPORT_INTERVAL`.